Client registrations, one for each `client_id` setting, count as receivers of agent identity keys when self-hosted Claude Managed Agents uses workload authorization grants. Each authorization server counts as a receiver too. The receiver rules for a planned key change or a leak therefore apply to them along with your MCP servers and gateways. Send each key set that you publish to the administrator of every authorization server.